# Design note: what remains valid after removing a Claude Tag connection

**Context.** Federated agent access lets Claude Tag call connected systems with a signed identity token, a JSON Web Token naming the organization and the requesting agent, in place of a stored credential. This note records how long access can linger after an admin removes a connection.

**Token lifetime.** Each token has an `iat` (issue time, in seconds since the Unix epoch), an `exp` set 10 minutes later, an `nbf` currently 15 seconds before `iat` (subject to change), and a unique `jti`. Early revocation is not possible. Claude Tag provides neither a revocation list nor an introspection endpoint, so a design can't depend on asking Anthropic whether a token has been withdrawn.

**Gateways.** A gateway that the organization runs reads the token from the `Authorization: Bearer` header and verifies it itself. After removal in the console, Claude stops using the gateway at once. Tokens issued earlier stay valid until their expiry, which arrives within 10 minutes.

**Cloud roles and authorization servers.** AWS, Google Cloud, and an authorization server take the token in an exchange and return a credential of their own. Claude stops using a removed role or server within about a minute. A credential obtained in an earlier exchange still works with AWS, Google Cloud, or the server until that credential expires.

| Removed | Claude stops using it | Still valid until expiry |
| :- | :- | :- |
| Gateway | At once | Identity tokens already issued |
| Cloud role or authorization server | Within about a minute | Credentials from earlier exchanges |

**Consequence.** For exchanges, the remaining window follows the expiry of the exchanged credential, not the token's `exp`.